**We're rolling out MCP at work. Does the protocol give IT a way to see or patch the servers people run on their laptops?**

No. The Model Context Protocol (MCP) cannot inventory, patch or contain processes on machines it does not manage. A local MCP server is an ordinary operating system process that a user's client application launches, usually over the stdio transport, and a user installed it like any other program. For IT, security and platform administrators, that makes local MCP servers a matter of endpoint and software governance, which is a responsibility you already hold. What's new is the package type. Finding out which servers exist, getting fixes onto machines and containing a bad process all have to come from your own endpoint management and software controls.